**Q: I've always been told to send thinking blocks back untouched. Why does Anthropic's keep-recent-turns example for compaction strip them?**

Because the history in front of them has changed. In that pattern, threshold compaction (beta, header `compact-2026-01-12`) pauses, and your app rebuilds the conversation as a `compaction` block, which holds the summary, followed by a few recent turns. Any thinking blocks in those turns came from a moment when Claude had the complete conversation in view.

On models with preserved thinking, such blocks go through a prefix check. With a summary standing where the original history was, they fail it, and a failed check can produce a 400 error. Removing `thinking` and `redacted_thinking` blocks from the kept assistant turn avoids that.